A junior analyst at a research boutique covers a retailer that reports next week, and her senior wants a short write-up beforehand that sketches how the quarter could go. She has installed the equity-research vertical plugin from Claude for Financial Services, Anthropic's `anthropics/financial-services` repository on GitHub, and looks through its slash commands for one that fits.

The command she needs is `earnings-preview`. Its front matter reads:

```
---
description: Build a pre-earnings preview with scenarios
argument-hint: "[company ticker]"
---
```

The description matches her task, and the argument hint shows what to supply: the retailer's ticker, typed after the command name. The repository's README says its output is draft analyst work for review by a qualified professional, so her senior still checks the preview before it is used.